Everyone who opens Omar's event-agenda app in a Zoom webinar rehearsal sees the same screen, whether they approved the app or wandered in as a visitor. He needs the app to tell them apart on load.

A Zoom App detects a participant's authorization state by calling `await zoomSdk.getUserContext()` and checking `user.status`. The Guest Mode example in the Zoom plugin, in Anthropic's knowledge-work-plugins repository, branches this way after configuring the SDK:

```javascript
const user = await zoomSdk.getUserContext();

if (user.status === 'authorized') {
  showFullApp();
} else if (user.status === 'authenticated') {
  showLimitedApp();
  showAuthorizeButton();
} else {
  showGuestView();
  showAuthorizeButton();
}
```

A status of `'authorized'` gets the full app. A status of `'authenticated'`, meaning a Zoom user who hasn't authorized the app, gets a limited app plus an authorize button. Any other value gets a guest view plus an authorize button. The `show...` functions belong to Omar's own app code.